**The escape function in a page-building script**

The escape function is the single point that every value passes through when a script generates a custom eval or hillclimb page for the `claude-api` skill's tooling. It is applied in element text and in attribute values alike. `build-report-lite.mjs`, which builds the lite report, is the model to follow. The JavaScript below illustrates the pattern and is not that script's own code:

```js
const escape = (v) => String(v)
  .replace(/&/g, "&amp;").replace(/</g, "&lt;").replace(/>/g, "&gt;")
  .replace(/"/g, "&quot;").replace(/'/g, "&#39;");

const cell = `<td title="${escape(tag)}">${escape(id)}</td>`;
```